Dosage form, available strengths, active ingredients, excipients (the inactive ingredients), appearance and packaging describe a study drug's formulation in a generated protocol. Its identity is given by generic name, trade name where one applies, and manufacturer. Regulatory status is either the approved indications and approval date, for an FDA-approved product, or "Investigational drug, IND number [if known], IND application [submitted/approved]", IND meaning Investigational New Drug. These items open Section 6.1 for drugs and biologics in Anthropic's clinical-trial-protocol skill (anthropics/healthcare).